**Q: What does the Claude Code panel in VS Code tell me about now that it used to keep quiet about?**

Claude Code 2.1.333 added three notices to the VS Code extension. First, a note appears in the conversation when a fallback model answers. Second, when Claude writes over a file that the editor can't show, a note appears on both the diff tab and the permission prompt.

The third concerns MCP servers. When an MCP server asks for input that the panel cannot show, VS Code now displays a notice. Before 2.1.333, such a request was declined silently, so the user had no notice that the server had asked for anything.